**There's no Beta badge on our MCP tunnel's page in claude.ai, so it can't be a research preview tunnel, right?**

The badge is only one of three signs, so its absence doesn't settle the question. A tunnel is a research preview tunnel if its page in claude.ai has any of these:

- A **Beta** badge
- **Beta token**
- No **Connect tokens** section

Check the other two before you conclude anything. It matters when you want to serve another MCP server through a tunnel in Claude Enterprise: if the tunnel is from the research preview, read Anthropic's guidance on upgrading from research preview first, before you add a route to the tunnel stack or ask an Owner to add a custom connector.